Nobody at a ticket-resale marketplace wants another dashboard to log into. When Claude was added to write event descriptions, an engineer assumed that watching it would mean adopting a separate monitoring product.

Claude's tracing uses OpenTelemetry, a vendor-neutral standard that most observability platforms support, so the traces can be viewed in the platform the team already has. The Claude API and the Anthropic SDK can both produce them.

Two terms explain what the engineer will see. A *trace* is the full record of one request as it moves through a system. A *span* is one step in that trace, for example a model request or a tool use. A description job that calls Claude and uses a venue-lookup tool would involve both kinds of step. Setup is through SDK tracing, API tracing, or both.